Camille is fine-tuning the animation of a custom character for her Claude desk pet, changing a few frames and checking the result many times in an afternoon. She has a USB cable on her desk and would prefer not to send the files wirelessly on every pass.

Normally a character pack, the folder of GIFs and `manifest.json` that defines a custom character, reaches Anthropic's claude-desktop-buddy device when the Claude desktop app streams it over BLE (Bluetooth Low Energy). For iterating, the repository has a script that skips the BLE round-trip. Run on the example pack, it looks like this:

```bash
tools/flash_character.py characters/bufo
```

The script stages the pack into `data/` and then runs `pio run -t uploadfs`, a PlatformIO command, directly over USB. Camille passes her own pack's folder in place of `characters/bufo`.